**Q: I assumed the app would add my Claude usage to its own subscription invoice. Now that we've linked our Claude Console organization, who charges us, and what does the money come out of?**

With linked billing (beta), Anthropic bills the linked usage, not the app. Any subscription the app charges is billed separately by the app.

Linked usage can be paid by:

- Credit you've purchased (your prepaid balance)
- Your invoice, if you're billed monthly
- Billing corrections from Anthropic
- Credits written into your agreement

Some promotional credits can't be used, and Anthropic may update the list of what can pay as its credit programs change.